A product manager at a telehealth scheduling startup, Daniel, has a one-paragraph pitch for a Zoom feature. Engineers are asking him two things: which of Zoom's developer offerings it should use, and what the steps to build it are.

The Zoom Plugin for Claude, in the anthropics/knowledge-work-plugins repository, has one planning entry skill for each question. A skill here is a workflow written in a `SKILL.md` file.

- `skills/plan-zoom-product/SKILL.md` picks the right Zoom developer product.
- `skills/plan-zoom-integration/SKILL.md` turns an idea into an implementation plan.

Daniel's first question is about product selection, so it belongs to `plan-zoom-product`. His second asks for a plan built from the pitch, which is the job of `plan-zoom-integration`. The Zoom Plugin's planning covers REST APIs, SDKs, webhooks, OAuth and MCP.